Priya teaches high school in Canada and has started looking at condos. She already uses Claude to plan lessons and wonders whether she could check what lenders are charging for home loans in the same place.

Ratehub Mortgage fits that need. It is a plugin, meaning an add-on for Claude, listed in the Claude marketplace with the description "Find and compare Canada’s best mortgage rates". Its subject is the Canadian mortgage market, which is the one Priya is buying in.

To get it, she visits the listing at claude.com/marketplace/plugins/ratehub-mortgage and selects "Add to Claude", a link that opens in a new tab. The listing also shows sample questions, one of which she could try first: "What are the lowest mortgage rates in Ontario right now?"